Listing, retrieving and canceling meetings from Claude map to the tool names `meetings-list_events`, `meetings-get_event` and `meetings-cancel_event`. For the invitees of those meetings, the matching names are `meetings-create_invitee`, `meetings-list_event_invitees` and `meetings-get_event_invitee`. These six meeting and invitee tools come from Calendly, and they are listed on Calendly's plugin page in the Claude marketplace, which is described as "Manage scheduling and access meeting recaps."